When the Claude API is under heavy usage, a non-streaming Messages request would normally see the overload as an HTTP 529 status. A streaming request can learn of the same problem differently: the failure may arrive in the stream itself, as a server-sent event. The event line reads `event: error`, and the data line is `{"type": "error", "error": {"type": "overloaded_error", "message": "Overloaded"}}`. The name to recognize for this case is `overloaded_error`, one example of the errors the API might occasionally send mid-stream.